Ten tasks went out and most came back aimed at the wrong base branch, because Priya never told Claude which one her team merges into. She is tempted to paste the branch name into each session and resend all ten at once.

Claude Code Projects (public beta) has a better place for that correction. A project runs each task as a thread, and every new thread begins with the project instructions. When threads guess or stall over a setup gap, the gap gets fixed a single time, either in the project instructions or in the environment. A missing branch rule like Priya's belongs in the instructions.

After the fix, she sends just one thread first. The remaining work goes out after that, and it goes out as new threads.